An assistant principal checks a seventh-grade lesson whose goal mentions rational numbers, yet every practice problem uses whole numbers. She also has to hunt through the pages to work out what each problem tests.

Both issues are covered by the math reference of Anthropic's `k12-lesson-plan-creation` skill. It counts a standard's number domain as part of problem variety. If the standard or the SWBAT learning goal says rational numbers, at least one required problem must use fractions or decimals, since whole-number-only sets do not cover it.

The reference also tells Claude to state once which problem carries each structural case, the exit ticket included. Structural cases are the distinct forms of a standard, from the baseline to the hardest. The stated purpose is that a coverage gap should be visible at a glance, both to Claude and to the teacher.